**"Message truncated or garbled" in Zoom Team Chat**

"Message truncated or garbled" is caused by special characters or by exceeding the 4096-character limit, according to the Team Chat troubleshooting guide of the Zoom plugin for Claude in Anthropic's knowledge-work-plugins repository. Its solution is a `sanitizeMessage` function that trims the message, strips control characters with a regular expression, and cuts the result to the limit:

```javascript
function sanitizeMessage(message) {
  return message
    .trim()
    .replace(/[\x00-\x1F\x7F]/g, '')  // Remove control chars
    .substring(0, 4096);                // Enforce limit
}
```